A second fingerprint printout shows whether a setup-created certificate authority (CA) on a Claude Enterprise MCP tunnel was actually replaced. Set it beside the old fingerprint you recorded. Identical values call for revoking nothing, checking the procedure's conditions again and restarting at **Delete the stored CA**. Different values let you proceed to the tool-call test, but not until Helm shows no old pod or, on Docker Compose, each added host holds the new server certificate.